**Annotated prompt reference: four prompts from the Claude Fable 5 field guide**

Anthropic's Thariq Shihipar gives these example prompts for Claude Code in "A field guide to Claude Fable 5: Finding your unknowns" (July 6, 2026). They follow a project from plan to merge.

**1. Before implementation: the plan**

```
Write an implementation plan in HTML, but lead with the decisions I'm most likely to tweak with: data model changes, new type interfaces, and anything user-facing. Bury the mechanical refactoring at the bottom, I trust you on that part.
```

Three kinds of decision go on top. Mechanical refactoring goes last because he trusts Claude with it.

**2. During implementation: the notes file**

```
Keep an implementation-notes.md file. If you hit an edge case that forces you to deviate from the plan, pick the conservative option, log it under 'Deviations', and keep going.
```

Claude is told not to halt at a forced deviation. It should take the conservative choice, record it and continue.

**3. After implementation: the pitch**

```
Package the prototype, the spec, and the implementation notes into a single doc I can drop in Slack to get buy-in. Lead with the demo GIF.
```

Three artifacts become one document meant for Slack, opening with the demo GIF.

**4. After implementation: the quiz**

```
I want to make sure I understand everything that's happened in this change. Give me an HTML report on the changes for me to read and understand with context, intuition, what was done, etc. and a quiz at the bottom on the changes that I must pass.
```

The report teaches first, covering context, intuition and the work done, and then closes with a quiz that he has to pass.